**Do Jupyter notebooks need separate handling in an `anthropic` 1.x migration?**

*Our data team has `.ipynb` files calling the `anthropic` Python SDK 0.x. I assumed text search can't see inside them.*

It can. An `.ipynb` file is JSON, and searches such as `rg -n -F "completions.create"` match inside the cell sources. Notebooks within the upgrade's scope get edited like the rest of the code.

Make your changes in the cells' source strings, and include the install lines, which carry their own version requirement:

```python
%pip install "anthropic>=1,<2"
```

The file must remain valid JSON after every edit, so take care with quotes when you change strings by hand. Classify notebook hits as you would any others: SDK calls change, while unrelated uses of the same name stay.